**Direct install link for VS Code?**

*Writing an onboarding note for my team. Is there a link that jumps straight to the Claude Code extension in VS Code, so nobody has to hunt for it?*

Yes. This link opens the Claude Code extension's page for VS Code:

```
vscode:extension/anthropic.claude-code
```

Opening the link isn't the whole job: each person then clicks **Install** on the page that appears. After that, they open Claude Code and sign in. Your note should also mention that the extension requires VS Code 1.94.0 or later, and that teammates on Cursor have their own link, `cursor:extension/anthropic.claude-code`.